A host like `us-46459.api.gong.io` is an example of the API base URL that Gong assigns individually to each company. When connecting Gong to Claude Tag, the admin looks up the company's own value in Gong under Company Settings > Ecosystem > API and copies it. That URL belongs in the connect form, on the **Advanced** tab, under the **Allowed websites** field.